**Managing Claude from inside a conversation in Claude Tag**

Several housekeeping jobs can be done straight from a message to Claude: seeing which commands exist, getting a link to a channel's settings page, restarting a session that is stuck or holds the wrong context, and checking whether Claude is still busy in a thread or channel. The same goes for muting or unmuting a thread, switching fast mode on or off, sending feedback, listing a channel's routines, and forking a thread's conversation into a new thread here or in another channel. Claude Tag handles all of these through commands, which are `!`-prefixed words placed immediately after `@Claude`. A workspace may have only some of them enabled.